Priya, a computational biologist, receives a new batch of single-cell RNA-seq data every few weeks. Before any downstream analysis she has to decide which cells are good enough to keep, and her current approach is a notebook of cutoffs copied from a former labmate, with plots she rebuilds by hand each time.

The single-cell-rna-qc skill for Claude covers this step. It gives Claude the ability to perform quality control (QC) on single-cell RNA-seq data. The skill follows scverse best practices, uses MAD-based filtering, and produces comprehensive visualizations, so both the filtering and the plots come from one place.

To use it, Priya downloads the skill's ZIP file and adds it to Claude. In Claude Code she unzips it into `~/.claude/skills/single-cell-rna-qc/`; in Claude.ai she uploads the zip file. Her data needs to be in .h5ad or .h5 files.